A small wholesaler's operations assistant has to check order status on supplier websites and fill in reorder forms there. While on Claude Opus 4.6, the developer wrote a separate script for each site, and the scripts break whenever a supplier rearranges a page.

The work happens inside webpages, which is what the browser use tool on Claude Platform is for. Claude Opus 5.6 supports it. For applications that migrate from Claude Opus 4.7, 4.6, 4.5 or 4.1, this support is new, as one of the changes that Claude Opus 5.6 includes from models released after those.

Once the assistant runs on `claude-opus-5-6`, the developer can try the browser use tool for the status checks and reorder forms, and compare the results with what the per-site scripts produce.